**Must I choose between streaming and typed output? I'd like both from Claude, and `parse()` in the `anthropic` Python SDK 1.x has no streaming option that I can find.**

You can have both, through a different method. The streaming helper `client.messages.stream()` accepts `output_format` and supports the same structured-output types as `parse()`, so a Pydantic model such as `Order` works there unchanged.

```python
with client.messages.stream(..., output_format=Order) as stream:
    message = stream.get_final_message()
```

You can't find the option on `parse()` because 1.x removed the `stream` argument from both `messages.parse()` and `beta.messages.parse()`. That argument never streamed anything in 0.x. Any older call written as `parse(..., stream=True)` should move to the streaming helper. Pass the class itself: the helper raises `TypeError` if `output_format` is a raw dict.